**Structured deck (pptx skill)**

A "structured deck" is the term that the pptx skill in Anthropic's `anthropics/skills` repository uses for a presentation built on four things: a theme, layouts, placeholders and sections. The skill creates new decks by writing a `pptxgenjs` script, and it instructs Claude to build every new deck in this structured way. The one exception is when the user asks for a quick throwaway. The skill gives two reasons: the deck can be restyled in one place, and it can be edited in PowerPoint without fighting it.